A hospital CIO wants one agreement to span chat, local tools, and cloud sessions, and plans to make the change over lunch on a busy Tuesday.

The setting is the unified HIPAA configuration on Claude Enterprise plans. When moving from chat only or from Claude Code and Cowork (local mode), the Primary Owner, with a verified email address, follows these steps:

1. Go to Organization settings > Data and privacy.
2. Select Apply unified HIPAA configuration.
3. Review the changes. Download the Implementation Guide, and the Business Associate Agreement (BAA) if none is on file, for legal and compliance review.
4. Select Apply unified HIPAA configuration again, which accepts Anthropic's updated BAA.

Settings start turning off upon confirmation, the change can't be undone, and earlier settings aren't restored automatically. She should choose a quiet time and keep an Owner available to turn features back on.